**Q: I assumed zero data retention applies to everything on the Claude API. Is Claude Managed Agents covered too, and do session transcripts disappear when a run ends?**

That assumption doesn't hold for this product. Claude Managed Agents, which is in beta on the Claude API (beta header `managed-agents-2026-04-01`), is not eligible for zero data retention (ZDR). One exception exists: self-hosted Managed Agents under Legacy ZDR.

Transcripts don't vanish at the end of a run either. A Managed Agents session is a stateful resource, and its transcript stays stored until you delete it. If you want a transcript gone, you need to delete it yourself.